Owen, a network engineer, tests the server that will carry his company's Claude Code traffic. His terminal sits blank for a moment, then the entire answer appears in one lump. The text is correct, so he is about to mark the test as passed.

The test failed. When a streaming request, sent with `curl -N` and `"stream": true` to `/v1/messages`, passes through an LLM gateway (the server that forwards Claude Code requests to a model provider), `data:` lines should arrive incrementally. A whole response arriving at once after a pause means the gateway is buffering, and buffering stalls Claude Code.

Owen needs to configure the gateway to pass server-sent events through as they arrive, including keep-alive pings, instead of holding the response until it is complete. He then reruns the request from a developer machine and watches the `data:` lines.